Defense Access, a tier of Anthropic's Cyber Verification Program (CVP), accepts applications from organizations and from individuals. It is available on Pro, Max, Ultra, Team, Enterprise, and the API. Because Red Team Access and Specialized Access are limited to organizations, Defense Access is the one tier an individual can apply for. The number of approved users has no default limit, although access granted to an individual covers only that person.